`effort` is the recommended control for weighing response quality against speed and cost on Claude Haiku 5.5. Setting it is optional. It is the better choice compared with shutting thinking off, although that option remains: at `high` effort or below, a Claude API request can disable thinking with the following setting.

```
thinking: {"type": "disabled"}
```

Without that setting, Claude Haiku 5.5 uses adaptive thinking, its default, in which the model determines when and how much to think.